A backend engineer has an hour before a team meeting and wants a money-advice chat demo running on his laptop. He needs the order of operations.

The finance assistant quickstart in anthropics/claude-quickstarts (`managed-agents/copilot-kit-ag-ui`), which connects a Claude Managed Agent to a CopilotKit chat interface, is set up in five steps. First, he checks the Node version, which must be 22 or newer. Second, he checks his Anthropic credentials. Third, he installs from the quickstart directory, which is an npm workspace root. Fourth, he provisions, meaning that the `ant` CLI creates the agent and its cloud environment. Fifth, he runs the app.

```sh
node --version                        # 22 or newer
npm install
ant apply --yes agents environments
npm run dev
```

The credentials check falls between the first and second commands.